A pub-quiz company keeps its question-pack standards as a string in a Python module. Every weekly agent run should be judged by those standards, and the developer would like to store them once and refer to them by ID.

In Claude Managed Agents (beta), those standards are an outcome's rubric: a markdown document of criteria that a grader scores. The Files API stores it for reuse across sessions. With the Python SDK, write the string to disk and upload the path:

```python
from pathlib import Path
from anthropic import Anthropic

client = Anthropic()

RUBRIC = """# Quiz Pack Rubric
- Contains six rounds of ten questions
"""
Path("/tmp/rubric.md").write_text(RUBRIC)

rubric = client.files.upload(file=Path("/tmp/rubric.md"))
print(f"Uploaded rubric: {rubric.id}")
```

Afterward, `rubric.id` identifies the uploaded file. A `user.define_outcome` event refers to it as `{"type": "file", "file_id": rubric.id}`.